Recording absorbance against elapsed time in the Allotrope Simple Model (ASM), a JSON standard for instrument data, takes two objects. One, `cube-structure`, lists `dimensions` and `measures` with entries such as `{"@componentDatatype": "double", "concept": "elapsed time"}` and `{"@componentDatatype": "double", "concept": "absorbance"}`. The other, `data`, holds the numbers under the same two names, for instance `"dimensions": [[0, 1, 2, 3, 4]]` and `"measures": [[0.1, 0.2, 0.3, 0.4, 0.5]]`. The schema overview of the instrument-data-to-allotrope skill (Anthropic's bio-research plugin) calls this pattern a data cube.